**`jdtls-lsp` and `kotlin-lsp`**

`jdtls-lsp` is the Claude Code code intelligence plugin for Java. It relies on the `jdtls` binary, which comes from Eclipse JDT.LS. `kotlin-lsp` is the plugin for Kotlin, and its binary is also called `kotlin-lsp`, available from JetBrains' Homebrew tap. Each plugin connects Claude Code to its language server so that Claude gets diagnostics and code navigation in terminal sessions.